**Q: I turned on automatic tool-result clearing, and since it happens on the server I can't tell whether it ever ran. Where do I look?**

Inspect `context_management.applied_edits` in the Claude API response. Tool-result clearing is the `clear_tool_uses_20250919` context edit, used with the `context-management-2025-06-27` beta, and it replaces old `tool_result` blocks with a short placeholder once context passes your configured trigger. When it fires, the response includes `context_management.applied_edits` with details on how many tool uses were cleared and how many tokens were freed.

Checking that field on each turn of your agent loop lets you log when clearing happened and how much room it recovered. For example, you can print a line per firing or mark those turns on a chart of context size.